**Routine quotes at World Wide Technology, before and after Claude**

At World Wide Technology (WWT), sales operations owns the quoting process. Greg Schloemann, VP in WWT's AI Transformation Office, described selling hardware and software solutions to the largest accounts as "very complex and very customized when you're dealing with Fortune 100 customers." Anthropic's case study of WWT compares routine quoting before and after sales operations built Claude automations for it.

| | Before Claude | Claude pilot |
|---|---|---|
| Who assembles the quote | A sales operations advisor | Claude automations, with the advisor reviewing |
| Systems involved | Supplier platforms and WWT's own systems | Supplier platforms and WWT's own systems |
| Time | 20 to 30 minutes to assemble | About 5 minutes until ready for review |
| Errors | Each manual step was a chance for an error to reach the customer | Built-in validation checks the quote |

The case study headlines the time saving as 75% faster to prepare a routine quote for review. That result comes from an early pilot on a few programs, in which the automations prepared 300 to 400 quotes a month.

The validation works on the bill of materials, which is the list of hardware and software in the configuration. It confirms that the list matches what the customer asked for and that it carries the correct pricing from WWT's vendors.

Schloemann described the effect on staff this way: "With our initial launch, we're automating routine quotes, which frees our advisors to focus on the complex, high-value work that needs a human touch, and to spend more time supporting our sellers and customers."